Before Fable can be enabled in Model Garden, Google's Advanced AI Safety Addendum must be accepted and prompt-response sharing with Anthropic turned on. Claude Fable 5.2, Claude Sonnet 5 and Claude Opus 4.8 are then enabled in the `vertex_region`, bearing in mind that regional endpoints offer only older models. Five `.googleapis.com` APIs are also needed: `iam`, `cloudresourcemanager`, `iamcredentials`, `sts` and `aiplatform`. The project choice matters because every model and endpoint in it is callable by the job's role. This preparation lets the Claude Security Plugin's GitHub Action run on Google Cloud's Agent Platform.